The higher the effort level (the Claude Platform setting that exchanges cost for intelligence), the more Claude Opus 5.5 would have paid for uncached input in Anthropic's SWE-bench Pro coding runs. With all input tokens billed at the input price and output left as recorded, cost over 478 problems came to 5.4 times the metered cost at `xhigh` (a single run), 3.8 times at `high`, 3.3 times at `medium`, and 2.4 times at `low`. The feature that avoids those multiples by caching repeated context is prompt caching.